A person handed a blank workbook to complete has to know which cells to change and what format entries should take. A brief legend answers the first question, and one row of realistic sample values answers the second. These additions belong in fill-in workbooks that Claude builds; inserting such a row into a file the user asked to have edited is forbidden. The rule is one of the output requirements in Anthropic's xlsx skill, kept in the anthropics/skills repository.